An online garden shop built on PHP gives Claude a tool that returns long product sheets. The developer wants to attach an extra field to each result and has been hunting for a callback that exposes it first.

The Claude PHP SDK's tool runner, a beta helper that runs tools and appends their results to the conversation, has no callback for mutating the `tool_result` block it generates. To add a field such as `cache_control`, which enables prompt caching, you construct the tool result yourself and hand it over with `$runner->pushMessages()`.

Doing so does not duplicate the result. `pushMessages()` flags the runner's state as mutated, and the runner then skips its automatic append for that turn. Push both parts of the exchange: the assistant message with Claude's content, and the user message holding your tool results.